The Session Join Pattern guide in the Zoom plugin (partner-built, in Anthropic's knowledge-work-plugins repository) begins its Linux prerequisites for the Zoom Video SDK with system packages. It refreshes the package lists with `sudo apt update` and then installs 19 packages in one command:

```bash
sudo apt update
sudo apt install -y build-essential gcc cmake libglib2.0-dev liblzma-dev \
    libxcb-image0 libxcb-keysyms1 libxcb-xfixes0 libxcb-xkb1 libxcb-shape0 \
    libxcb-shm0 libxcb-randr0 libxcb-xtest0 libgbm1 libxtst6 libgl1 libnss3 \
    libasound2 libpulse0
```